**Q: A releases-only plugin hasn't moved in bump-plugin-shas and there's no loud error. Could that just mean the author has never published a release?**

Yes, that is one cause. For an entry flagged `releases-only`, which tracks GitHub releases instead of HEAD, the `bump-plugin-shas` action from anthropics/claude-plugins-community treats an HTTP 404 as no published release. It holds the pin quietly and records the entry in its `skipped` output. A private or renamed upstream repository returns a masked 404 that is indistinguishable from having no releases, so that case is also held quietly. Other lookup failures, such as rate limits or transport errors, produce a loud per-entry skip that names the HTTP status.